MagicSchool's writing feedback tool lets teachers customize assessment criteria for each assignment. Students then upload their drafts, receive instant, constructive feedback aligned with teacher expectations, and can engage with the AI about that feedback. MagicSchool is a Claude-powered AI copilot for K-12 educators and students. Founder Adeel Khan describes the benefit to each side: "The student gets a low-stakes opportunity to improve their essay before turning it in," and "The teacher gets higher quality essays to grade."